Deal parameters, returns and the investment thesis went on an Executive Summary sheet. Five-year projections filled a Financial Model sheet, while three scenarios and an IRR (internal rate of return) sensitivity table made up Scenario Analysis. Seven mapped risks formed Risk Assessment, and public company multiples appeared under Comps & Valuation. That was the layout of the Excel workbook Claude built for MediTech Solutions in Claude Academy's "Build financial models" example, matched to the firm's investment committee template standards.